**Q: In the Code w/ Claude 2026 session on the slide-generation agent, I assume the testing ran on made-up prompts and only scored how good the slides were. Correct?**

No on both counts, going by the description of that session, "Evals for taste: Hill-climbing a slide-generation agent". It says the eval system, the setup used to evaluate the agent, was built from real user projects. The system was rubric-driven, so scoring followed defined criteria, and it was replayable, so the evaluation could be run again.

Quality was one of five signals. The description lists quality, cost, latency, error and token signals, and it states that the system delivered them in under 6 hours per model change.